An engineering manager discovers that developers across her department have connected Claude Code to different sets of outside tools. She keeps a wiki page of approved tools, but it is only a list, and she cannot say that it reflects what the agent can really use.

Managed MCP is the control suited to this. It gives an organization central control of the Claude Code agent's tool surface, which is the set of tools available to the agent. With it, the question of tooling is handled centrally and no longer rests on a wiki page alone. The AI-native SDLC playbook from Claude Academy names managed MCP among the controls for a platform team to set up. Its rough rollout order puts managed MCP after plugins and private marketplaces and ahead of enterprise deployment.